**Example of `notifications/subscriptions/acknowledged` (MCP 2026-07-28)**

`notifications/subscriptions/acknowledged` confirms a `subscriptions/listen` subscription in the Model Context Protocol (MCP) 2026-07-28 specification. A complete message reads:

```json
{
  "jsonrpc": "2.0",
  "method": "notifications/subscriptions/acknowledged",
  "params": {
    "_meta": {
      "io.modelcontextprotocol/subscriptionId": "listen-1"
    },
    "notifications": {
      "toolsListChanged": true,
      "resourceSubscriptions": ["file:///project/config.json"]
    }
  }
}
```

The `params.notifications` object lists what the server agreed to honor for subscription `listen-1`. Here that means tool-list changes (`toolsListChanged` is `true`) and updates to the resource `file:///project/config.json` (listed under `resourceSubscriptions`).